**Q: A colleague told me Chat in Claude Desktop on third-party (3P) can never run code, so I'd have to open a Code session to crunch a data file. Is that right?**

A: That holds only while advanced file analysis is off. When advanced file analysis is on, Claude in a Chat conversation can run code in a local sandbox against the files you attach. If the conversation is inside a project, the code can also run against files in the project's folders. The code runs only in that sandbox and never on the host itself, and Chat has no shell access. With advanced file analysis off, the sandbox VM is never started for Chat.